Picking by date seems easy: a car wash chain's admin offers to remove whichever certificate entry looks older now that Claude's membership tools answer again. The developer asks for a comparison against a list instead.

On a Claude Enterprise MCP tunnel, once the tool call test passes on a certificate authority (CA) that setup added, the lost CA is removed by following "Revoke an unused certificate." Print the CA fingerprint of each install, stopped ones included, and add any old CA that a proxy might still serve. An Owner compares that list with the unrevoked CAs under **Certificates** and revokes the old one, which is missing from the list. Revoke only when no replacement is under way and each install passes a tool call test on the CA that stays, since requests fail immediately on an install still using a revoked CA. Research preview tunnels need release 3.0.0 or later.